**Q:** Before I trust what a completed model spits out, how can I test that the formulas actually work?

**A:** Six formula integrity checks appear in the 3-statement-model skill from Anthropic's anthropics/financial-services repository, meant to be run before relying on a template's outputs:

- Trace precedents (select a formula cell → Formulas → Trace Precedents) to verify it references the correct inputs.
- Trace dependents to verify key inputs flow to the expected output cells.
- Step through complex calculations with Formulas → Evaluate Formula.
- Check for hardcodes, since projection formulas should reference assumptions rather than contain hardcoded values.
- Enter simple known test values and confirm the expected results.
- Confirm the same formula logic applies across all projection periods.